If a new chat in Claude Desktop isn't using Chrome even though setup is finished, check the chat's "Connectors" drop-down: the browser entry is off by default and must be switched on by hand in every conversation. The entry gets into that drop-down through a setup in the app. Select "Settings" after clicking your initials at the lower left, click "Configure" for the connector, toggle it on, and install the extension if it's missing. The connector to look for is Claude in Chrome, which requires a paid plan.